Error messages raised by a tool function are visible to Claude. A tool function is a Python function that Claude can call in an application built with the Claude API, and when it fails with a clear message, Claude might retry the call with corrected parameters. A weather tool that raises "Location cannot be empty" is an example: Claude might respond by calling the function again with a proper location value. A retry is possible, not guaranteed.